If you send a prompt to begin a Claude Code cloud session and find it returned to the input box, resending is the remedy, after one step that depends on what went wrong. A server error calls for a short wait, plus a visit to status.claude.com should the problem repeat. A lost connection calls for inspecting your internet link along with any proxy or VPN in use. Both cases appear under the notice "Your new session couldn't start".